**Could I just call every pre-upgrade dump `backup.age`?** *Self-hosted Claude Managed Agents. One fixed name would make my script simpler, and I'm not sure why it's encrypted anyway.*

A fixed name would destroy your previous backup, because `age`, the encryption tool, overwrites a file that already exists. Choose a name that isn't in use. Kubernetes and Docker Compose deployments both pipe the `pg_dump` output into the same final step, with the old release's number in place of `<old-version>`:

```bash
age -r "$(cat cma-backup.agepub)" -o cma_server-<old-version>.dump.age
```

Before running it, confirm that no file with that name is already there. As for encryption, the dump holds all session history in plain text, so it's encrypted with your public backup key, `cma-backup.agepub`. Restoring it later requires the matching private key, `cma-backup.agekey`.